**Q: What does the finished document from `/employment-legal:worker-classification` look like?**

The template in Anthropic's claude-for-legal repository is titled "Worker Classification Analysis" and sits under a work-product header that differs by the user's role. It opens by listing the proposed arrangement, the jurisdiction, the purposes and the tests applied, each test with a pinpoint cite and currency date. Six sections follow, in this order:

```markdown
### Bottom line
### Classification
### Test results
### Gap analysis
### Escalation
### Next steps
```

The Bottom line says whether you can proceed, need to fix something first, or should stop, and gives the reason in one sentence.